**kubectl commands for self-hosted Claude Managed Agents logs? Need migration and server output.**

First set `$server` to the name of the server's Deployment, then print both logs in that terminal:

```bash
server=$(kubectl -n cma-server get deployment -l anthropic.com/role=server -o jsonpath='{.items[*].metadata.name}')
kubectl -n cma-server logs job/$server-migrate
kubectl -n cma-server logs -l anthropic.com/role=server --prefix --tail=20
```

The second line prints the migration log, which covers the database schema change that runs before the servers start. The third prints the end of each server's log. When the tail isn't enough and you want to search everything a server has logged, replace `--tail=20` with `--tail=-1`.